The Compliance API's Activity Feed has a record for one Claude Console security switch in particular: **Allow API keys to perform sensitive actions**, which decides whether API keys may send sensitive Admin API requests such as inviting someone or removing a member. Each change to that switch, whether it turns the setting on or off, appears in `claude_organization_settings_updated`. Inside it, the update that identifies this setting is named `api_key_sensitive_actions_enabled`. The same update name is used in both directions.